**Shortening old Claude replies before resending them**

*My history is getting long. Any harm in rewriting Claude's previous Messages API responses into compact versions before I send them back as `assistant` messages?*

Don't rewrite them. When you continue a conversation on the Claude Messages API, the response's `content` goes back into `messages` as an `assistant` message with no edits. That `content` is an array of blocks, and text may be only part of it: `thinking` blocks and `tool_use` blocks can appear there as well. During tool use, those blocks must be returned just as the response delivered them. Store the array that you received, send that same array back, and then add your next `user` message after it.